Circuit-board autorouting takes minutes, and an electronics design assistant has Claude ask "is it done yet?" through repeated status checks, each one a request. The developer wants Claude to pause until the layout is ready.

Async tools on the Claude Messages API provide a wait tool, declared in `tools`, that Claude calls when it has nothing else to do or say until a result arrives. The application answers that call, so the waiting happens on its side with no request open.

Anthropic's example Python loop treats a response that calls only `wait` in two ways. While a call is running, it holds the wait call, leaving it unanswered until a running call finishes or the time limit passes. It then answers the wait call and sends the late results in the same message. With no call running, it answers right away. The API measures no timeout, so the limit is the application's.